Selecting "Allow a quality drop" in `/claude-api latency-optimize` does not mean lower-scoring changes get applied to a Claude application automatically. The setting keeps faster changes even when their eval score falls, and reports each one's score and time beside those of the current setup. The developer then picks what to apply. If the question of which result to apply goes unanswered at the end, nothing is applied.